**Our finance team says another company gets monthly invoices for the Claude API, but all we ever get are receipts. Is something set up wrong?**

Probably not. Anthropic issues two kinds of billing documents for Claude API and Console usage, and the one you get depends on how your organization pays. Organizations on a paid usage contract receive usage invoices, which arrive from Stripe at the end of every calendar month. Organizations on prepaid billing receive credit purchase receipts instead, one for each usage credit purchase. If you buy credits up front and see a receipt each time, that matches prepaid billing. The other company is most likely on a paid usage contract.